**Can I collect batch results today and resume tomorrow morning?**

*Chatty question, sorry! Our Claude batch wraps up in the evening, and the script that handles paused requests runs the next morning. Tokens last a day, so we're covered, right?*

You may not be. With Resumable Messages (beta, header `resumption-2026-10-08`), a resumption token lives for 24 hours, and that period begins when its own response completes. The end of the Message Batch doesn't reset it. A request that paused early in a long batch has already used up part of its window, so its token can expire soon after the batch ends. Trigger the follow-up batch as soon as you have the results. The deadline applies only to creation: the token has to be valid when you create the new batch.